Dan maintains the sign-up form for a community sports league in his spare evenings. A rewrite is nearly done. If he releases it with bugs, families could lose their places, and if he holds it back, they stay stuck with a form that already fails. He has no team to share the work.

His dilemma has two sides and a time limit, and the review from What If the Lookout Built This addresses all three. The plugin, listed in the Claude marketplace by Lex from SigmaStudioz, gives a plain-verdict review when asked to have the Lookout take a look. According to the listing, that review has "the harm of shipping carelessly weighed against the harm of waiting, and the work fitted to one person's hours." Dan can add the plugin to Claude, describe both risks and his free evenings, and ask for the Lookout's review.